**With Managed Agents outcomes, isn't the agent just marking its own homework?**

No. In Claude Managed Agents (beta), an outcome is a task plus a rubric that the session works toward in an iterate, grade, revise loop, and the grading step belongs to a separate grader. That grader has an independent context window, apart from the agent's. It scores each iteration against your rubric and reports the gaps back to the agent criterion by criterion, so the agent learns which specific requirements are still unmet before it revises. This is why the rubric should consist of explicit criteria that can each be graded independently.